**Practice Problems: Customer-Facing Criteria for Claude Ticket Routing**

The figures in these problems are invented. Each describes a support organization that routes tickets with Claude.

**Problem 1.** Of 2,000 tickets, 1,440 were resolved during the first interaction with the customer. Name the metric and assess it.

*Solution.* This is the first-contact resolution rate, here 72 percent. It falls within the typical industry range of 70 to 75 percent and below the 80 percent or higher that top performers achieve. A higher rate would indicate efficient routing and well-prepared support teams.

**Problem 2.** Post-interaction surveys give a customer satisfaction (CSAT) score of 91 percent. Does that prove that routing is correct?

*Solution.* The score meets the aim of 90 percent or higher, though top performers often reach at least 95 percent. It does not isolate routing. CSAT reflects overall happiness with the support process, and effective routing contributes to it.

**Problem 3.** Routing accuracy is 94 percent for English, the primary language, and 78 percent for Portuguese. Is multilingual handling on target?

*Solution.* No. The multilingual criterion aims for no more than a 5–10 percent drop in accuracy for non-primary languages, and this drop is larger.

**Problem 4.** An audit last year found 93 percent accuracy for one customer group and 92 percent for another. No audit has been run since. Is bias mitigation satisfied?

*Solution.* The gap between those two groups was inside the target, which is consistent routing accuracy within 2–3 percent. However, the target covers all customer groups, and bias mitigation calls for routing decisions to be audited regularly.